Some developers never open API documentation, and conformance tests need something observable to check. A message raised at the moment code uses a deprecated Model Context Protocol feature serves both needs. In Node.js it might come through `process.emitWarning`, in Python as a `DeprecationWarning`, and a configurable logger is another idiomatic option. SEP-2596 (Final, created 2026-04-17) asks Tier 1 SDKs for this runtime warning at the SHOULD level, starting once the revision that deprecates the feature has been released as Current.